Customer-owned storage adds a step ahead of attaching a customer-managed key (CMEK), your own encryption key, to a Claude Platform workspace. You first connect a storage destination to your organization under **Storage destinations**, and you attach the key after that. A workspace that uses Enterprise Frontier Safeguards (EFS, in beta) follows the steps for setting up EFS on Claude Platform. With Anthropic-managed storage, nothing remains to do once the key is selected under **Encryption key** and saved.